**Q: Surely once traffic leaves from my server's address, Claude sees it as a server call, even if my gateway just passes the browser's request along?**

The Claude API goes by the `Origin` header, which browsers add. A request that your back end forwards as it is keeps the browser's `Origin`, so the API treats it as a browser request. It's then accepted only with `anthropic-dangerous-direct-browser-access: true`, and settings such as legacy zero data retention (Legacy ZDR) or HIPAA readiness block it with a 401 `authentication_error` even when that header is present. Have the back end create a new request to the Claude API instead. Server-side HTTP clients normally don't add `Origin`, and neither rule applies to a request without it.